# Worked example: clicking through the build-dashboard sortable table

The `build-dashboard` skill in the data plugin of Anthropic's `anthropics/knowledge-work-plugins` repository builds its detail table with `renderTable(containerId, data, columns)`. Every entry in `columns` has a `field`, a `label` and, optionally, a `format`. Suppose a dashboard has one plain column for region and one column for revenue whose `format` is `'currency'`.

**First render.** The function writes an HTML table with the class `data-table` into the container's `innerHTML`. Revenue cells pass through `formatValue(row[col.field], col.format)`, the skill's number formatter, while region cells show their raw values. The rows appear unsorted, because `sortCol`, the variable that tracks the sorted column, begins as `null`. No header has an arrow yet.

**First click, on Revenue.** Each header cell is styled with `cursor:pointer` and calls the global `window.sortTable(field)`. Revenue is a new column, so it sorts descending and its header shows ▼.

**Second click, on Revenue.** The column is already the sorted one, so the direction toggles to `'asc'` and the header shows ▲.

**Third click, on Region.** A different column resets the direction to `'desc'`, and ▼ moves to the Region header.

All three clicks run this code:

```javascript
window.sortTable = function(field) {
    if (sortCol === field) {
        sortDir = sortDir === 'asc' ? 'desc' : 'asc';
    } else {
        sortCol = field;
        sortDir = 'desc';
    }
    const sorted = [...data].sort((a, b) => {
        const aVal = a[field], bVal = b[field];
        const cmp = aVal < bVal ? -1 : aVal > bVal ? 1 : 0;
        return sortDir === 'asc' ? cmp : -cmp;
    });
    render(sorted);
};
```

The sort works on the copy made by `[...data]`, so the order of the original `data` array never changes. Values are compared with `<` and `>`, and the result is negated for descending order.